A data engineer at a research lab notices that some responses about stored documents include the text and others leave it out. She wants to know what decides this and how to ask for one or the other.

The setting is `view`, an optional argument of the `anthropic_beta_bedrock_memory` data source in the Anthropic Terraform provider (public beta). A memory is a text document inside a memory store, and `view` controls whether a `memory` or `memory_version` in the response includes its `content`. It accepts "basic" or "full". The default depends on the operation: `full` on retrieve, and `basic` on list, create and update. With `full`, list operations return at most 20 items per page.

```hcl
data "anthropic_beta_bedrock_memory" "protocol" {
  memory_store_id = "memstore_..."
  memory_id       = "mem_..."
  view            = "basic"
}
```